After moving from a neuroscience lab to an immunology group, a postdoc notices that Claude still frames its suggestions around mouse brain slices. She corrects it in chat after chat and would prefer to fix the outdated detail where it is stored.

If the detail sits in Claude's memory, the notes Claude carries from one chat to later ones, she can change it herself. She opens Settings and looks for the memory section. What is there can be both read and edited, so she can review the notes and correct the part about her former lab. Should the section be hard to locate, she can ask Claude where it is. One exception applies: memory may be off, or her institution may have turned it off.